**I set `pause_after_compaction`, and now my manual Claude API tool loop stops halfway through long tasks. What did I miss?**

Your loop probably continues only on `tool_use` and `pause_turn`. With `pause_after_compaction` set, a response can also come back with the stop reason `compaction`, and a manual loop has to treat that as a reason to go on. In Python:

```python
if response.stop_reason in ("tool_use", "pause_turn", "compaction"):
    messages.append({"role": "assistant", "content": response.content})
```

Handle the compaction turn like the other continuing turns: append its full `response.content` to `messages`, then send the next request. Don't execute any tools for it. Tools run only when `stop_reason` is `tool_use`, so keep your tool-execution branch tied to that single value.